**Q: We're a JumpCloud shop. Is there a walkthrough for Claude SSO, or only for Okta?**

JumpCloud has its own guide. Single sign-on (SSO) for Claude Team plans, Enterprise plans and Claude Console organizations is configured through WorkOS, Anthropic's provider for domain verification and SSO setup, and the Identity Provider-specific instructions live in the WorkOS integration docs at workos.com/docs/integrations. The guides listed for Claude cover six providers:

- Okta SAML
- Entra ID SAML (formerly Azure AD)
- Google SAML
- OneLogin SAML
- JumpCloud SAML
- Duo SAML

Yours is at workos.com/docs/integrations/jumpcloud-saml. Anyone still looking for "Azure AD" should use the Entra ID SAML guide, since that is the product's current name.